Snapshot dates in model IDs are written differently on the two Google Cloud offerings of Claude. When you migrate from Claude Models on Google Cloud (Anthropic managed) to Claude Models on Google Cloud (Google managed), a model earlier than Claude 4.6 swaps the hyphen before its date for `@`. Claude Haiku 4.5 goes from `claude-haiku-4-5-20251001` to `claude-haiku-4-5@20251001`. Beyond such IDs and unsupported features, Messages API calls through the SDK client need no edits. A cURL request, by contrast, requires a new URL, new headers, and a new body.